A new team lead at a marketing agency noticed that AI in his company's chat tool could search and summarize conversations, and he asked a colleague whether it pays attention to who is allowed to see which channel. His colleague pointed to Anthropic's customer case study on Slack. Among the results it lists for the collaboration between Slack and Anthropic, it says Slack has respected content and channel permissions for enterprise security. Slack's AI features are built on Claude models and include search, summaries of channels and threads, and recaps. The permissions named are of two kinds, those on content and those on channels, and the stated purpose is enterprise security. The statement is Anthropic's description of what Slack achieved through the collaboration.